Lossless reconnection in Claude Managed Agents (beta) pairs a new session event stream with the session's event history. A reopened stream does not replay anything emitted before it opened, so the history covers that earlier period. The order is fixed: open the new stream, list the full history and store its event IDs as a set of seen IDs, then tail the live stream while dropping each event whose ID the history already returned.